**Q: How should team-specific Claude Cowork training differ from the general session? Is a polished demo for each department enough?**

A demo walkthrough is what to avoid. Department-level enablement for Claude Cowork means customized sessions with executive sponsors, focused on workflows relevant to that team, and each session should center on a real task from the team's actual work.

Teams should also leave equipped to continue. Give them workflow templates that are ready to customize, plus the skills and plugins relevant to their function. Skills are instruction sets that Claude loads dynamically to perform better on specialized tasks, and plugins are bundles that package skills, connectors and subagents together. This tailoring separates department sessions from the general 30–60 minute All-Staff 101 workshop.